The engineering head of a furniture-assembly help app owns her company's Claude Team plan and expects that to be sufficient for connecting a Google Cloud project. A sister division's Anthropic organization is linked to hers, and she holds no senior role there.

Linking a cloud account in Anthropic's Verification Portal requires one of these roles:

- **Claude Console:** Admin
- **Claude Team or Claude Enterprise plan:** Owner or Primary Owner

Her Owner role qualifies in her own organization. The requirement extends further, though: you need a qualifying role in every organization that is linked to yours in the portal. She has to get such a role in the sister division's organization too, or someone who already holds one in both does the linking. These Anthropic roles are separate from the cloud-side requirement, which for Google Cloud is a project owner.